For routing a cease-and-desist letter that has arrived, one of four labels is attached to the sender's claim: substantial, debatable, weak or frivolous. The label is a structured read only and does not amount to an opinion on the merits, and it carries an `[SME VERIFY]` tag. This is the "Triage rating" field of the memo written in receive mode by `/ip-legal:cease-desist`, a skill in the ip-legal plugin of Anthropic's claude-for-legal repository.